Two versions of a prompt for sorting customer emails sit in Kwame's editor, and he cannot tell which is better. He also has to decide which Claude model his support tool should use. So far he has judged by trying one or two emails and going with his impression, and a teammate who did the same reached the opposite conclusion.

A small eval can inform both decisions. An eval, short for evaluation, is a test of how well a prompt or model performs, and running a small one on one's own data is a way to test prompts and choose a model. For Kwame, that data is his real support email. Claude Academy's "Build with Claude" collection teaches this approach, and he can pick the eval material at https://academy.claude.com/collections/build-with-claude.